**My habit from CI jobs is to assume any process in the container can grab the repo token. Same deal with Claude Managed Agents?**

That assumption doesn't carry over. The GitHub Personal Access Token that you pass as `authorization_token` on a `github_repository` session resource is never placed inside the container. When the agent runs `git pull` or `git push`, or makes GitHub REST calls against the attached repository, the request is routed through an Anthropic-side git proxy. The proxy injects the token after the request has left the sandbox.

Since the token isn't in the container, no code running there can read or exfiltrate it, and that includes code the agent writes itself.